**A gap between making a call and its start**

Time can pass between the moment a script makes a call and the moment it runs. The agent might be responding, listing the thread's scripts, or ending a script. Other calls might be running or awaiting your answer. A different cause is a rate limit on the organization's sessions, which halts the rest of the thread's work until the server retries the call. All of this is server scheduling under async tools (beta) in Claude Managed Agents.